**Route attachments by file extension?**

*In my Python exporter for Claude Enterprise projects I pick the download call from `filename`: `.md` and `.txt` one way, everything else another. Good enough?*

Route on `type` instead. Every entry from the Compliance API's List project attachments has one of two shapes, and `type` names it. A `project_file` is an upload such as a PDF, image, or spreadsheet, fetched with Download file content. A `project_doc` is a plain-text document, fetched with Get project document content. Extensions can mislead, since a Word file that claude.ai converted to text when it was added is a `project_doc`.

```python
for entry in page["data"]:
    if entry["type"] == "project_file":
        ...  # Download file content
    elif entry["type"] == "project_doc":
        ...  # Get project document content
```